Anthropic's `<frontend_aesthetics>` prompt, published November 12, 2025 as design guidance for Claude, contains a list of four generic AI-generated aesthetics to avoid. The list covers fonts, color schemes, layouts and overall character, and it singles out purple gradients on white backgrounds among the clichéd color schemes:

```
Avoid generic AI-generated aesthetics:
- Overused font families (Inter, Roboto, Arial, system fonts)
- Clichéd color schemes (particularly purple gradients on white backgrounds)
- Predictable layouts and component patterns
- Cookie-cutter design that lacks context-specific character
```